The `idp_hint=claude` parameter asks a connector's authorization server to skip its login form and sign the person in with Claude. It should take effect a single time for each request from Claude that the server has saved. Once the server has sent its sign-in request or shown its optional Continue with Claude page for that saved request, the hint is used up. This limit keeps the person from getting stuck in a redirect loop. Signing in with Claude is a Beta Service.